# Code review: a GitHub CI checker on the Claude Agent SDK (Python)

The change under review connects an agent to the GitHub MCP (Model Context Protocol) server. The comments compare it with the Claude Cookbook observability agent notebook of September 12, 2025.

```python
github_mcp = {
    "github": {
        "command": "docker",
        "args": ["run", "-i", "--rm", "ghcr.io/github/github-mcp-server"],
        "env": {"GITHUB_TOKEN": os.environ.get("GITHUB_TOKEN")},
    }
}
options = ClaudeAgentOptions(
    model="claude-opus-5-5",
    mcp_servers=github_mcp,
    allowed_tools=["mcp__github"],  # restricts the agent to GitHub tools
)
```

**Comment 1: token wiring.** Running the official image through `docker run -i --rm` matches the Cookbook, but the token handling differs. `GITHUB_TOKEN` is the name in `.env`, loaded by `load_dotenv(override=True)`. The Cookbook hands it to the container as `GITHUB_PERSONAL_ACCESS_TOKEN` in two places:

```python
load_dotenv(override=True)
github_mcp = {
    "github": {
        "command": "docker",
        "args": ["run", "-i", "--rm", "-e", "GITHUB_PERSONAL_ACCESS_TOKEN",
                 "ghcr.io/github/github-mcp-server"],
        "env": {"GITHUB_PERSONAL_ACCESS_TOKEN": os.environ.get("GITHUB_TOKEN")},
    }
}
```

**Comment 2: the inline comment is wrong.** Listing a tool in `allowed_tools` affects permission prompting and leaves availability unchanged. As written, the agent keeps Bash and could reach GitHub through the `gh` CLI. Please add the option that does the restricting:

```python
disallowed_tools=["Bash", "Agent", "WebSearch", "WebFetch"],
```

**Comment 3: state the read-only scope.** That list names no GitHub tools, and the GitHub server includes tools for managing issues and pull requests. The Cookbook scopes its CI analysis in the prompt text, ending with "Do not create issues or PRs - this is a read-only analysis." Add the same sentence here, and note for maintainers that the limit lives in the prompt and not in the tool options.